**Denying permission prompts in unattended Claude Code runs**

An unattended print-mode run (`claude -p`) may have no one available to respond when Claude Code raises a permission prompt. Claude Code can be told to deny those prompts itself, and the way to do so is to pass `none` to `--permission-prompts`:

```bash
claude -p --permission-prompts none "query"
```

Leaving the flag out keeps the default, `host`. In that case each prompt goes to the Agent SDK host or to the tool given with `--permission-prompt-tool`.